A hobbyist developer on the Claude Pro plan built a small remote MCP (Model Context Protocol) server that returns public train timetables. It has no accounts, passwords or keys, and he wants Claude to use it without a login step.

When he adds it as a custom connector, a connection to a server outside the Connectors Directory made by its URL, the **No sign-in** option in the **Add custom connector** dialog fits. With **No sign-in**, anyone with access to the server URL can use the connector, which suits data he is happy to leave open.

The dialog doesn't show the **OAuth client** setting for this choice. Claude connects from Anthropic's infrastructure, so his server must be reachable from the public internet on port 443. Should he later put an OAuth flow on the server, **OAuth** or **Sign in now** would make each user sign in first.